**Q: Is J.Crew's Style Advisor only for women's clothing? And which countries did it launch in?**

No, it covered both. When J.Crew launched Style Advisor on November 12, 2026, the AI stylist on JCrew.com was available for women's and men's styles. The launch market was the U.S. Style Advisor runs on Claude and recommends complete outfits instead of single products. At the time of the launch, J.Crew planned to bring it to more markets and product lines over time, so the U.S. availability for women's and men's styles describes where things stood on launch day.